**Where's the off switch for Access Transparency? I can't find one in the Claude Console. And does every customer get it?**

You can't find it because there isn't one. Access Transparency, which records views of your organization's data by Anthropic employees, can't be turned off in the Claude Console, and it can't be turned off through the API either.

As for who gets it, the capability is offered to eligible customers, not to every account. Your contract terms are one place to learn whether your organization qualifies. The other is your Anthropic account representative, who is also the person to contact when you want Access Transparency enabled for a whole organization.